Before each print job, a 3D-printing prep agent inspects a model file through a long sequence of one-after-another steps, all added to the conversation in a single turn. The history it resends never changes by a byte, yet each Claude API request pays to store all of it again.

The likely cause is the 20-block lookback window in prompt caching, which limits how far back a previous cache entry can be found. A single turn that appends more than 20 positions pushes the previous entry out of the window. Every request then rewrites the whole conversation with byte-identical payloads, so payload diffs and cache diagnostics show nothing.

The developer should count the positions that one turn adds, treating a run of parallel tool calls as one position. Above 20, explicit `cache_control` breakpoints on content blocks fit better than automatic caching's single breakpoint.